Switching which company manages your Claude service on Google Cloud changes how the connection is built. A cURL call moving from Claude Models on Google Cloud (Anthropic managed) to the Google managed offering needs a new URL, headers, and body. SDK users install the package for the Google managed client and substitute names. Go trades `googlecloud.NewClient()` for `vertex.WithGoogleAuth()`, Java trades `GoogleCloudBackend` for `VertexBackend`, and Rust trades `google_cloud::Client` for `vertex::Client`. C# goes from `AnthropicGoogleCloudClient` to `AnthropicVertexClient`, PHP from `Anthropic\GoogleCloud\Client` to `Anthropic\Vertex\Client`, and Ruby from `Anthropic::GoogleCloudClient` to `Anthropic::VertexClient`. In Python, `AnthropicGoogleCloud` gives way to `AnthropicVertex`.